A status alert in Zoom Team Chat can be assembled in four steps: a title in `head`, a status message inside a `section` component with a sidebar color, details in `fields`, and buttons in `actions`. Green (`#10b981`) marks a successful build, and red (`#ef4444`) marks a failure. The partner-built Zoom plugin's Message Card Components Reference, in Anthropic's knowledge-work-plugins repository, uses this layout for its Error Notification sample and for the Build Notification sample below.

```javascript
{
  "content": {
    "head": {
      "text": "Build #123 Complete",
      "sub_head": { "text": "main branch" }
    },
    "body": [
      {
        "type": "section",
        "sidebar_color": "#10b981",
        "sections": [
          { "type": "message", "text": "✅ Build completed successfully" }
        ]
      },
      {
        "type": "fields",
        "items": [
          { "key": "Branch", "value": "main" },
          { "key": "Commit", "value": "abc123" },
          { "key": "Duration", "value": "2m 34s" }
        ]
      },
      {
        "type": "actions",
        "items": [
          { "text": "View Logs", "value": "view_logs", "style": "Primary" },
          { "text": "Deploy", "value": "deploy", "style": "Default" }
        ]
      }
    ]
  }
}
```